Agent Skills through the API (folders of instructions, scripts, and resources for Claude) support thirteen models across the Opus, Sonnet, and Haiku families.

- Opus: `claude-opus-5-6`, `claude-opus-5-5`, `claude-opus-5`, `claude-opus-4-8`, `claude-opus-4-7`, `claude-opus-4-6`, `claude-opus-4-5-20251101`
- Sonnet: `claude-sonnet-5-6`, `claude-sonnet-5-5`, `claude-sonnet-5`, `claude-sonnet-4-6`
- Haiku: `claude-haiku-5-5`, `claude-haiku-4-5-20251001`

A Messages API request that uses Skills on any of these models must also include the code execution tool.